When searching Microsoft Entra sign-in logs for requests from Claude's Microsoft 365 connector that a Conditional Access policy blocked, filter by the member who is affected. A resource filter drops some rows from view and shouldn't be used. An application filter is less dependable than a member filter too, because the blocked requests can be logged under either of two applications: M365 MCP Client for Claude or M365 MCP Server for Claude.